**If I patch `storedVersions` too early in the self-hosted Claude Managed Agents move to Agent Sandbox `v1beta1`, Kubernetes will reject it, won't it?**

It won't protect you. Kubernetes doesn't check whether you finished storing every object as `v1beta1` (step 4) before you record `v1beta1` as the CRDs' only stored version (step 5). Verifying the order is your job.

The damage shows once `v1alpha1` is gone: any object you missed can be neither read nor deleted. Before touching `storedVersions` on your GKE cluster, repeat step 4's cluster-wide empty-patch loop, fixing whatever caused refused patches, until every line it prints ends in `patched (no change)`.